The developer of a study app budgeted for lecture handouts by counting their words, then noticed that `input_tokens` in the response's `usage` ran higher than the estimate. The gap comes from how the Claude API counts a PDF sent in a `document` block.

Two things determine the token count: the total text extracted from the file and the number of pages. Each page is supplied both as text and as an image, so it carries a text token cost and an image token cost. The text portion typically comes to 1,500–3,000 tokens per page, depending on how dense the content is. By that range, a 10-page handout would typically use 15,000–30,000 text tokens, with the page images added on top. For figures on particular handouts, the developer can use Claude's token counting feature, which estimates costs for specific PDFs.